With no unsummarized turns in the history, there is no kept thinking for a new system prompt or tool list to invalidate. That is the basis of the lossless way to edit `system` or `tools` on the Claude API: summarize every message, then apply the edit on the request that follows. Invalidated thinking in kept turns is the sole risk of such an edit after a summary block has been placed first in the history. The summarizing step is on-demand compaction, requested under beta `compact-2026-09-04` with this field:

```json
"compaction": {"type": "summarize"}
```